A technology journalist profiling legal software startups wants to know how large Wordsmith's customers are and whether anyone demanding has examined its security. Anthropic's case study on Wordsmith, which builds AI-powered legal technology with Claude at its core, addresses both questions. It says the platform now serves organizations ranging from major UK PLCs (public limited companies) to NASDAQ-listed companies. It also says the platform has passed stringent security reviews, including an evaluation by Anthropic's own legal team. According to the case study, the combination of technical capability and enterprise-grade security enables legal teams to deploy AI assistance across their entire workflow while maintaining compliance standards. The journalist can report these points as claims from Anthropic's case study.